Wanting the approval screen to look trustworthy, the maker of Quillpost, a newsletter editor, proposes calling its app "Official Claude Newsletter Writer." That name breaks the naming rules for Linked billing apps. Linked billing is the beta feature that lets customers pay for Claude usage through their own Claude organization.

Customers read the app's name when they approve, so it should open with the product's own name, in the pattern of "Example Analytics for Claude." It can't start with "Claude," "Anthropic," or a look-alike of either, and the word "official" can't sit next to either name. "Quillpost for Claude" fits, and it is entered when creating the app in the Claude Console.

The logo affects what customers see too. An app with no uploaded logo is shown to them by its initials.